A venture analyst is assembling a list of small education companies that have reached a very large audience with AI, and she wants one example she can describe accurately in two sentences.

StudyFetch fits her list. Anthropic's case study on the company classifies it as a small business in the education industry, located in North America, that builds on the Claude Platform. StudyFetch uses Claude to transform educational content into personalized learning experiences, with the aim of helping students master complex subjects. Among the results the case study lists for StudyFetch with Claude is scaling to serve millions of students globally. Her note should attribute the "millions of students" figure to Anthropic's case study, which gives no more exact count.